# Release checklist: agents and MCP servers in a Claude Code plugin

Use this list before sharing a Claude Code plugin that bundles subagents (Markdown files under `agents/`) or MCP servers (which give Claude tools from an external system). The plugin in the examples is named `my-plugin`.

- [ ] **Check your Claude Code version.** The validator's `.mcp.json` check needs v2.1.281 or later.

- [ ] **Run the validator.** In your shell, from the plugin directory:

```bash
claude plugin validate .
```

- [ ] **Resolve MCP errors.** An error on a server entry in `.mcp.json` means that Claude Code would drop the entry at load time.

- [ ] **Repair broken agent frontmatter.** The validator finds agent files whose frontmatter fails to parse. Seeing such an agent load is no reassurance, because it can do so with all of its fields ignored. The signs are a name taken from the file and the description `Agent from my-plugin plugin`.

- [ ] **Look for duplicate server names.** Besides `.mcp.json`, servers can come from the `mcpServers` key in the manifest, `.claude-plugin/plugin.json`. Its value may be an inline server map, the path of a JSON file, or an array of these. Where both places define the same name, the manifest's server replaces the one in `.mcp.json`, so make sure the manifest holds the version you intend to ship.

- [ ] **Test in a session.** Run `/reload-plugins` or open a new session, then run `/mcp`. A server named `db` should be listed as `plugin:my-plugin:db`.